**Is there a plugin in the Claude marketplace that can turn a recorded talk into subtitles with timings?**

Yes. Transcription & Subtitles is a plugin listed in the Claude marketplace for this job. According to its listing, it takes the speech in an audio or video file and produces two things from it: text, and subtitles in SRT format with timestamps. SRT is a subtitle file format, and the timestamps mark when each piece of speech occurs. The listing names one place that the input comes from, which is your MegaScenes library. A recorded talk kept in that library, whether saved as audio or as video, is the kind of file that the plugin is described as transcribing.